A 30-minute wait on every release was the problem: an internal tool that ships as one binary needed roughly eight minutes per platform to build with the Python toolchain, across its build matrix. Moving the code to TypeScript cut the compile to about two seconds, made the binary start 6x faster, and let the team retire a separate deployment pipeline. Anthropic's July 2026 Claude Code migration guide describes this as the port run by Mike Krieger, co-lead of Anthropic Labs.